# Troubleshooting entry: messages and symptoms from MCP skills in Claude Code

An MCP skill is a skill that a Model Context Protocol (MCP) server or a claude.ai connector serves to Claude Code. When one fails to load, the wording on screen indicates who can fix it.

## You can fix these yourself

**`Unknown command`, or Claude reads the command as ordinary text.** Send the same command again.

**A prompt containing `Claude Code could not read whether your organization limits this connector`.** Restart Claude Code.

**A claude.ai connector shows tools but no skills, and Claude Code is older than v2.1.347.** Update to v2.1.347 or later from the latest release channel.

## Wait first, then escalate

**`scan of this skill has no result yet`.** Try again in a minute, and once more after 15 minutes. If the message is still there after those retries, ask the connector's provider to look for a cause, such as an unsupported `.zip` archive in the skill.

## Only the provider can answer these

**`scan stopped this version`.** Report it to the connector's provider.

**A connector or server shows tools but no skills, and the version case above doesn't apply.** Ask the provider whether it serves skills to Claude Code at all. Anthropic keeps skills off for some connectors, so working tools do not prove that skills are on offer.

The two scan messages call for different handling: the one about having no result yet starts with retries, while the one about a stopped version goes straight to the provider.